With eight quarters of results in hand, a corporate finance associate wants one picture of sales and per-share profit together, and another of how fast sales grew against the prior year.

The earnings-preview-beta template in the S&P Global plugin (anthropics/financial-services) has a Chart.js helper for each. `createRevEpsChart` draws a combo chart: revenue as bars on the left `y` axis and diluted EPS as a line on a right-hand `y1` axis. `createRevGrowthChart` draws year-over-year growth as bars, green for zero or positive values and red for negative:

```js
backgroundColor: growthData.map(v => v >= 0 ? COLORS.green + 'cc' : COLORS.red + 'cc'),
```

The revenue and EPS chart takes all eight quarters. The growth chart receives only quarters where y/y growth can be computed, which needs the year-ago quarter too, so he passes the most recent four labels and values.